Getting Claude Code running in Amazon Bedrock, teaching it a team's conventions through CLAUDE.md, and converting everyday workflows into agent skills that can be reused were the three activities listed for one Code with Claude session in San Francisco. The listing allotted 45 minutes for all three. That session carried the title "From Code to Orchestration: Building with Claude in Amazon Bedrock."